Forty developers at Mei's company each connect different outside tools to their coding agents, and as head of IT governance she has no single place to say which ones are acceptable. She would like one set of rules that applies to every agent.

The JFrog plugin for Claude Code addresses this through the JFrog AI Catalog. According to the plugin's listing, the MCP tools an agent uses, meaning the tools it connects to through MCP, are controlled through that catalog, which enforces centralized allow and block policies across all agent activity.

The listing says the result is "a single point of control over both the artifacts flowing through your pipelines and the tools your agent is allowed to use." Artifacts are governed in Artifactory and tools in the AI Catalog. A developer unsure of Mei's rules can ask Claude Code, "Which MCP am I allowed to install?"